`readOnlyQuery` is the only tool named under "Tools" in the Claude marketplace listing for the Starburst plugin on claude.com. It comes from the Starburst MCP server, the server behind that plugin, which the listing says "exposes a secure, read-only SQL tool for Claude." The plugin's stated purpose is the secure retrieval of data from a user's federated data sources, and no second tool appears in its listing.